SEP-2567 (created 2026-03-11) names handle exposure as its main security consideration. The Model Context Protocol (MCP) proposal replaces sessions with explicit state handles, which are server-minted IDs that the model carries between tool calls. Those handles end up in places that session IDs did not: chat logs, subagent prompts, copy-paste buffers and potentially other users' screens. The proposal calls this a change in exposure surface, not a new class of vulnerability.